**Is there a way to control Claude's Google Calendar actions one by one, say turning off a specific tool entirely?**

Yes, through **Tool permissions**. Go to https://claude.ai/customize/connectors/yours, select **Google Calendar**, and find **Tool permissions**. The choices are:

* **Needs approval**: the starting value for tools that make changes.
* **Always allow**: Claude can use the tool without asking, and this lasts until you select **Needs approval** again.
* **Blocked**: the tool is turned off.

One caution on **Needs approval**: in the **Auto** permission mode, Claude can still use such a tool without asking unless an automated check flags the action as risky. On Team and Enterprise plans, an Owner or Primary Owner can limit these choices.